**Big refactor ahead in Claude Code. How do I get an outline before any edits? And is picking a different model the only way to get more thinking out of it?**

For the outline, run `/plan` before the large change, and Claude writes a plan. On the second point, switching models isn't your only control, because Claude Code has two separate commands. `/model` changes which model you are using, whereas `/effort` adjusts how much reasoning the model applies. If you are happy with the current model and just want more or less reasoning on this refactor, `/effort` is the one to run. All three commands are meant for use in the middle of a task, inside the session.